**Resolved roster versions for a Bedrock coordinator agent**

A Create Agent request to the Claude Managed Agents beta on Amazon Bedrock can name roster agents by ID string, by versioned reference or as `{"type":"self"}`. The response reports every one of them in a single form with a concrete version:

```json
{"type": "agent", "id": "<agent ID>", "version": 2}
```

These references fill the `agents` array of a `coordinator`, the topology whose primary thread spawns session threads. A single-threaded agent has no roster and shows null instead. The response field holding either value is `multiagent`.